**Plugin bundle**

A plugin bundle is the main submission type in Anthropic's directory, the catalog people browse inside Claude. It is one listing for a plugin folder, and that folder can hold skills, commands, agents, hooks, and MCP server references in any combination. The directory lists it as a plugin with all of its components. A plugin bundle comes from a GitHub repository, and the repository must be public before the listing goes live.